**Claude Haiku 5.5 on Amazon Bedrock, existing `computer_20251124` code, InvokeModel. Viable?**

Yes. On Amazon Bedrock, five additional models accept the `computer_20251124` beta version of the Claude computer use tool: Claude Haiku 5.5, Claude Sonnet 5.5, Claude Opus 5.5, Claude Fable 5.2, and Claude Mythos 5.2. They need the `computer-use-2025-11-24` beta value. With the InvokeModel API (`bedrock-runtime`), that value doesn't travel as a header. Add it to the `anthropic_beta` array in the request body, alongside your other fields:

```json
{
  "anthropic_beta": ["computer-use-2025-11-24"]
}
```

The extra support is stated for Amazon Bedrock specifically. On the Claude API, Claude Opus 5.5 accepts only `computer_toolset_20260801` and returns a 400 error for earlier versions.